**My company supposedly has self-hosted Managed Agents, but I can't see it**

*A colleague says our company already got access to self-hosted Claude Managed Agents. I assumed I'd have to file my own request as well. Is that right?*

Check your organization first. If you belong to a Claude Console organization that already has access, sign in to the Claude Console at https://platform.claude.com and switch to that organization. If you had the self-hosted documentation open before you switched, reload the page afterward.

When none of your organizations has access yet, the way to request self-hosted Claude Managed Agents is to contact your Anthropic account team.